`anthropic.messages.stream` in the Anthropic Ruby SDK streams a Claude API response using Server-Sent Events (SSE). The example passes `max_tokens`, `messages`, and `model`, and gets back a stream. Calling `each` on that stream yields its events one by one, and every event has a `type` that the block prints.

```ruby
anthropic = Anthropic::Client.new
stream = anthropic.messages.stream(
  max_tokens: 1024,
  messages: [{role: "user", content: "Hello, Claude"}],
  model: Anthropic::Model::CLAUDE_OPUS_5_6
)

stream.each do |message|
  puts(message.type)
end
```